**Why a long response finishes late**

When a Claude API request takes a long time to complete, the length of what the model writes is a natural place to look. Generation is sequential: a token is written only after the one before it, and this applies to thinking as much as to the answer the user reads. Anything left unwritten is time removed from the request. The lever that targets this part of the wait is output token reduction.